Plugins extend Claude Code Desktop, the Code tab of the Claude desktop app, with more capabilities. Installing a plugin can add skills, agents, MCP servers, and more. Skills are reusable prompts you invoke when needed, and the ones that plugins supply can be browsed by typing `/` or clicking **+** → **Slash commands**. The Code tab is available on Pro, Max, Ultra, Team, and Enterprise subscriptions.